**Who approves an issue with a 🚀 reaction**

Approving a GitHub issue in the Long-Horizon Coding Agent demo is done with a rocket (🚀) reaction, and the checklist for a first run says that reaction should come from an approved account. Those accounts are named by GitHub username, separated by commas, in a variable on the target repository. The deployment checklist for this archived Anthropic demo calls that repository variable `AUTHORIZED_APPROVERS`.